A release engineer keeps a test script on her branch that, among other chores, calls git to publish results. She assumes it can't do damage during a Claude Code watch, because Claude's direct merge and force-push commands are blocked when Claude acts without a message from her. A watch is Claude's ongoing work on a pull request, which starts after `/ship`'s review or with `/steward`.

That block doesn't cover what her script does. During a watch, Claude runs programs from the branch, such as tests, and those programs can merge or force-push with her credentials. Claude Code checks only the command that starts the program, under the session's permission mode. The git calls inside the script aren't checked that way, so she reads what her branch's tests and scripts run before leaving a watch unattended.